**Timeline: harness fixes in Anthropic's long-horizon coding agent demo**

The repository `riv2025-long-horizon-coding-agent-demo` was built for the AWS re:Invent 2025 demo and is now archived. Its agent builds full-stack applications from GitHub issues, using AWS Bedrock AgentCore and the Claude Agent SDK. The project's `CLAUDE.md` records these fixes, and its configuration as of 2026-02-26 lists the model `us.anthropic.claude-opus-4-6-v1`.

**Issue #17, commit `8dfdae7`: phase ordering.** Grading language in the prompts was replaced with phase-completion incentives. The agent had been building only a frontend. After the change it built in the correct order: shared → infra → backend → frontend.

**Issues #20-21: IAM role mismatch.** CDK, the AWS tool that deploys infrastructure defined in code, attached its policies to `AmazonBedrockAgentCoreSDKRuntime-*`, when they belonged on `claude-code-agentcore-role`. The container crashed silently. The repair was to add `AGENTCORE_ROLE_NAME` and `VPC_ID` as Makefile defaults for the `deploy-infra` target.

**Issues #17 and #22: no wait for deployment.** In both runs the agent wrote the CDK infrastructure and the backend Lambda handlers at the same time. It never waited for the CI/CD deployment, and it never wired the `VITE_API_URL` variable, which holds the API address, into the frontend. Commit `3744400` responded with a CDK-first deployment flow.

**2026-02-26: flow verified.** A live agent run confirmed the new wait-then-wire behavior. The agent committed CDK code and stub handlers first, then polled the deploy-state record in SSM (AWS Systems Manager). It wrote the full handlers after the deployment succeeded and created `frontend/.env` with `VITE_API_URL`.